**Q: I figured the one-page summary in the scientific-problem-selection skill would run 500 words or more. Is that about the target?**

The target is shorter. In Skill 8 (Integration and Synthesis) of the Bio-Research plugin's scientific-problem-selection skill, the 1-page written summary totals about 250-300 words and could serve as an abstract. It has four paragraphs. The first gives the setting and problem in 2-3 sentences, and the second describes the approach and its novelty in 3-4 sentences. Paragraph three explains why the project will work, drawing on risk mitigation and your advantage, in 2-3 sentences. The final paragraph covers impact and timeline, again in 2-3 sentences.